**IP allowlist: who sets it up and who should consider it**

The organization IP allowlist is an optional control, configured by an organization admin, that limits which IP addresses your requests can come from. Within a Claude Managed Agents (beta) deployment, consider it when two things are true: you use the first-party Claude API, and your organization's requests come from fixed public IP addresses that you control. Any address left off the list can be locked out.